The beta row for thinking between tool calls on Microsoft Foundry (hosted on Azure) holds one model, Claude Haiku 4.5. On Microsoft Foundry (hosted on Anthropic) and Claude Models on Google Cloud (Google managed), the Messages API beta for interleaved thinking covers an additional model, which also needs the beta and the deprecated extended thinking. That model, unlisted on the Azure-hosted variant, is Claude Opus 4.5.